Working groups and interest groups in the Model Context Protocol (MCP) project differ in the weight of their decisions. A working group's decisions are binding within the group's scope, and they move through three steps in order: lazy consensus (silence until a deadline counts as consent), then a vote, then escalation. An interest group's decisions are non-binding and are reached by rough consensus.